A pull request at a fitness-coaching app proposes replacing Claude Opus 4.6 with Claude Opus 5.6, and the reviewer asks for a plain before-and-after of the headline specifications. MTok means one million tokens.

| | Claude Opus 4.6 | Claude Opus 5.6 |
| :-- | :-- | :-- |
| Base input / output price per MTok | $5 / $25 | $4 / $20 |
| Reliable knowledge cutoff | May 2025 | October 2026 |
| Default effort (Claude API) | `high` | `medium` |
| Context window | 1M | 1M |
| Max output | 128K | 128K |

The base price drops and the model's knowledge is more recent, while the token limits stay put. The row needing attention is effort, the parameter that steers how much the model thinks. If the app never sets it, requests on the Claude API shift from `high` to `medium` after the migration.